"Connector use" is a depth signal in Claude Enterprise analytics, one of the measures of how much members rely on Claude. It tells an admin which of the organization's tools matter and how much Claude acts inside them. When connector use is low, the admin reviews the connector scope the organization has set and asks whether it allows connectors to create value in members' workflows.